Marisol runs a small design agency and uses Claude Code to maintain the studio's website. Whenever a request seems to hiccup, she cancels it and resends her prompt a few times, assuming nothing will recover unless she does.

Her manual resending duplicates work that Claude Code does on its own. For transient failures, the tool makes up to 10 retries before any error reaches the screen, and it spaces them with exponential backoff, meaning each wait is longer than the one before. One limit matters: a failure that lands partway through Claude's response is not always retried.

So Marisol can let the request run. If a runtime error does appear, she should read it as the outcome after recovery: every retry that applied to that failure has already happened. This behavior is the same in the CLI, the Desktop app and cloud sessions.